When the trial period ends for a customer of a crossword-clue generator, the developer wants that customer's IAM role to stop calling Claude entirely. A `Deny` on `CreateInference` went in, yet the customer's overnight bulk jobs still get submitted.

Claude Platform on AWS controls access with AWS IAM, and it treats live requests and batch submissions as two different actions. `CreateInference` authorizes `POST /v1/messages`, while `CreateBatchInference` authorizes `POST /v1/messages/batches`. Blocking one has no effect on the other, so a policy that is meant to prevent all model calls must name both:

```json
{
  "Version": "2012-10-17",
  "Statement": [
    {
      "Effect": "Deny",
      "Action": [
        "aws-external-anthropic:CreateInference",
        "aws-external-anthropic:CreateBatchInference"
      ],
      "Resource": "*"
    }
  ]
}
```

With both actions denied, neither the synchronous route nor the batch creation route is open to the role.